Mateo inherited a Next.js marketing site that the team runs with Yarn, using `yarn dev` instead of `npm run dev`. He wants the app preview to start it the team's way, on port 3000.

The Claude Desktop Code tab stores dev server settings in `.claude/launch.json`, at the root of the folder selected when the session started. Mateo edits the file to read:

```json
{
  "version": "0.0.1",
  "configurations": [
    {
      "name": "web",
      "runtimeExecutable": "yarn",
      "runtimeArgs": ["dev"],
      "port": 3000
    }
  ]
}
```

Here `name` is a unique identifier for the server, `runtimeExecutable` is the command, `runtimeArgs` holds its arguments, and `port` is where the Next.js app listens.